**`POST /v2/meetings/{meetingId}/registrants`**

`POST https://api.zoom.us/v2/meetings/{meetingId}/registrants` adds a registrant to a Zoom meeting. The body carries `email`, `first_name` and `last_name`, and the response includes a `join_url` for that registrant. The example in the Meeting Automation guide of the partner-built Zoom plugin for Claude also sends `custom_questions`, an array of `{ title, value }` objects:

```javascript
const response = await axios.post(
  `https://api.zoom.us/v2/meetings/${meetingId}/registrants`,
  {
    email: registrant.email,
    first_name: registrant.firstName,
    last_name: registrant.lastName,
    custom_questions: [
      { title: 'Company', value: registrant.company },
      { title: 'Role', value: registrant.role }
    ]
  },
  { headers: { 'Authorization': `Bearer ${accessToken}` }}
);
```